A bike-share operator has a script that invites new support staff to its Claude Console organization. The script authenticates with an API key, and this call comes back with HTTP 403:

```
POST https://api.anthropic.com/v1/organizations/invites
```

The developer should read `error.details.error_code` in the response. A value of `api_key_sensitive_actions_disabled` means the Admin API rejected the request because it arrived with an API key. Inviting someone is a sensitive action, the Admin API's term for a request that can change who has access, weaken the organization's protections, or move its data. By default, no type of API key can perform one.

To fix it, resend the invite with an access token that has the `org:admin` scope. Also unset `ANTHROPIC_API_KEY`, since the SDK and the `ant` CLI send the key when both credentials are set.